**Fetching the tools an MCP server offers (Python)**

To obtain the tools that an MCP server makes available, for example before sending them to Claude, a Python client awaits a request on its client session from the MCP Python SDK. The list itself is found in the `tools` attribute of the object that comes back. The client wrapper class in the Claude Academy course "Claude with Amazon Bedrock" packages these two steps as a method named `list_tools`:

```python
async def list_tools(self) -> list[types.Tool]:
    result = await self.session().list_tools()
    return result.tools
```